Inactive threads alone do not prove that a Claude Managed Agents (beta) session has gone idle. A workflow run that is still running can keep the session marked `running` while its threads do nothing, and any one running thread has the same effect. For `idle`, two things hold: no thread works, and some thread waits on the client. The aggregated value is found in the session's `status` field (`Status` in C# and Go).